**I never remember slash commands. I believe the LegalZoom plugin for Claude also takes ordinary questions about a contract. True?**

True. The `/review-contract` command is one way to get an analysis from the LegalZoom plugin, but you can also ask in everyday language. Its marketplace listing offers two sample requests: "Review this NDA for red flags" and "What are the liability risks in this agreement?" The first concerns a non-disclosure agreement, and the second targets one kind of provision. The listing says that all AI-generated analysis from the plugin includes confidence scores and clear disclaimers that it does not constitute legal advice.